Bearer authentication replaces signing; the two are not combined in one request. So a developer who copies a signed cURL command for Claude in Amazon Bedrock (`bedrock-mantle`) and adds an Amazon Bedrock API key, AWS's name for the bearer token, has some deleting to do. Add the token header:

```bash
-H "Authorization: Bearer <token>"
```

Then strip out whatever served request signing. Examples of what to remove are the `--aws-sigv4` option, the `-u` option and the `x-amz-security-token` header.